Python code that measures many strings in Claude tokens can avoid repeating the request by putting it in a function that goes from `str` to `int`:

```python
from anthropic import Anthropic

client = Anthropic()
def count(text: str) -> int:
    return client.messages.count_tokens(
        model="claude-opus-5-6",
        messages=[{"role": "user", "content": text}],
    ).input_tokens

print(count("First draft"), count("Second, longer draft"))
```

File contents, command output and literals all work as the argument. Replace `claude-opus-5-6` when inference runs on another model ID. This `count` helper rests on `client.messages.count_tokens` from the Anthropic Python SDK.